An inventory agent for a theater's costume department, built on Claude Sonnet 5.6, edits its own past: it swaps instructions, deletes stale reminders and trims bulky old turns. It keeps hitting a 400, `Invalid signature in thinking block ... bound to a different conversation`, because signed reasoning blocks are being replayed against a changed history.

The durable cure on the Claude API is an append-only transcript: nothing already sent gets altered. Four mechanisms take the place of edits:

- mid-conversation `role: "system"` messages or tool-change messages, added later in the conversation;
- turn-scoped `clear_at` reminders, which stay in the history and are never deleted;
- server-side context editing;
- summary-only compaction.

The costume agent appends a `role: "system"` message when instructions change, leaves its `clear_at` reminders in place, and drops its own trimming code in favor of context editing or compaction.